The Lost to Follow-Up subsection (7.3) of the FDA clinical protocol template, bundled with the clinical-trial-protocol skill in anthropics/healthcare, tells protocol writers to describe the nature and duration of study follow-up. It also asks them to describe their plans to minimize loss to follow-up and missing data. The template's stated reason is that study validity becomes a potential issue when participants are lost to follow-up, since information important to evaluating the endpoints is then lost.